Auto mode in Claude Code runs `git status` less often as of version 2.1.329. The aim of the change was that most requests wait less in large repositories. It comes with a side effect: a git command that discards changes may be blocked until the working tree has been checked.